An operations engineer at a shipping company already gathers activity data from internal systems in one place that his team runs. Staff have started using Claude in their spreadsheets, slides, documents and email, and he wants records of that activity sent to the same place.

Anthropic offers this for Claude for Excel, Claude for PowerPoint, Claude for Word and Claude for Outlook. On the Enterprise plan, an organization can stream data from these add-ins to its own OpenTelemetry collector, the endpoint that receives the streamed records. Anthropic names three kinds of data: prompts, tool calls and document references.

The plan is the first thing for him to confirm. The four add-ins are open to Mac and Windows users on any paid plan, but Anthropic describes streaming to an OpenTelemetry collector as something available on Enterprise.